Some patterns in Zoom's older Zoom Apps samples remain usable, by the assessment of the Zoom plugin's zoom-apps-sdk migration guide. The Firebase pattern is still valid in zoomapps-serverless-vuejs, which is slightly outdated at `@zoom/appssdk` ^0.16.21. The Y.js pattern is still valid in zoomapps-texteditor-vuejs, outdated at ^0.16.7. Caution applies to the Layers API, which may differ in the outdated zoomapps-customlayout-js (^0.16.8). The oldest version listed, 0.16.0, belongs to zoomapps-advancedsample-react, an outdated sample that works although an update is recommended.